**Post-incident review: a translation job recorded as empty**

*What happened.* A TypeScript service used Claude Managed Agents (beta) in a cloud environment to translate product descriptions. The agent saved its translations to `/mnt/session/outputs/`, the directory that the Files API captures. The service listed the session's files the instant it received the `session.status_idle` event, found no outputs and marked the job as failed. A manual listing later showed the translations.

*The listing code.* The collection loop itself was correct and matches the standard pattern for use after a turn completes:

```ts
for await (const f of client.beta.files.list({
  scope_id: session.id,
  betas: ["managed-agents-2026-04-01"],
})) {
  if (!f.downloadable) continue;
  console.log(f.filename, f.size_bytes);
  const resp = await client.beta.files.download(f.id);
  const text = await resp.text();
}
```

*What was ruled out.* The team first suspected the `scope_id` value, the filter that restricts a list to one session. It must be the ID from `sessions.create()` passed verbatim, such as `sesn_011CZx...`, because the API validates the prefix. The service passed `session.id` untouched, so the ID was not at fault. The `betas` entry, which the filter requires, was also present.

*Cause.* Output files take roughly 1 to 3 seconds after `session.status_idle` to be indexed and appear in `files.list`. The service queried inside that window.

*Fix.* The service now retries the listing once or twice when it comes back empty, and only then reports missing output. The team counts entries that pass the `downloadable` check, because mounted input files also appear in a session-scoped list.